# Worked example: a Google sign-in to Vertex AI from Claude for Excel

Priya's organization deployed Claude's Office add-ins on the Vertex AI direct path, where the add-in authenticates through Google OAuth and calls Vertex AI with no gateway between them. During setup, the organization created a Google OAuth client. Her sign-in uses the OAuth 2.0 authorization-code grant and proceeds as follows.

1. **Before sign-in.** The add-in generates a random value called `state` and stores it locally.
2. **Redirect.** After Priya signs in to Google, her browser lands on `pivot.claude.ai/auth/callback`. The URL has two query parameters: `state`, and `code`, a one-time authorization code that is not itself an access token. An MCP connector authorization would use the same grant but land on `pivot.claude.ai/auth/gateway-callback`.
3. **Copy and paste.** The callback page is static and has no server-side logic to store, forward or exchange the code. It reads the two parameters, offers a Copy button, and instructs Priya to paste the value back into the add-in in Excel.
4. **State check.** The add-in compares the pasted `state` with the one from step 1 and rejects a mismatch. Suppose an attacker started a sign-in and persuaded Priya to finish it. The `state` would not match the one her add-in stored, so the add-in would refuse it.
5. **Token exchange.** The code alone cannot be redeemed. Google's token endpoint also requires the `client_secret` of the organization's OAuth client. That secret was provisioned into the add-in's configuration on Priya's machine, as on every user's machine, and the add-in sends it only to `oauth2.googleapis.com` during the exchange. Anthropic does not have it.